**Q: ROI report prompt from claude-code-monitoring-guide. Any setup needed before I run it?**

One prerequisite is listed: the Linear MCP server has to be configured in Claude Code first. The Claude Code ROI report generation prompt tells Claude to use the Linear MCP to analyze sprint velocity and to report issue completion from actual Linear data, so that connection must exist. The anthropics/claude-code-monitoring-guide repository gives this command for adding it:

```bash
claude mcp add linear -s user -- npx -y mcp-remote https://mcp.linear.app/sse
```

The command registers a server named `linear` and runs `mcp-remote` through `npx`, pointed at `https://mcp.linear.app/sse`. After that, the report itself is produced with a `claude -p` command.